**Q: We enabled both the desktop app's browser and the Chrome extension for our team. Which one does Claude open first? I expected everyone to get the same one.**

Starting defaults differ from person to person. When a Team or Enterprise organization turns on both the built-in browser in Claude Desktop and Claude in Chrome, users who already use Claude in Chrome keep the extension as their default. Everyone else starts with the built-in browser.

Each user can then choose which browser Claude opens first, with the **Preferred browser** option in their own settings. Two colleagues in the same organization may therefore see Claude open different browsers for similar tasks.